Tomasz, a freelance web developer, heard from a friend about a Claude Code add-on that summarizes what his sessions produced, and he wants it on his laptop before a client call. That add-on is the Receipts plugin, which Anthropic keeps in its `claude-plugins-official` marketplace. Inside Claude Code, the install is a single command:

```
/plugin install receipts@claude-plugins-official
```

The part before the `@` is the plugin name, `receipts`, and the part after it is the marketplace it comes from. Once it is installed, Tomasz can type `/receipts` to generate a personal impact report from his own session transcripts, covering the last 30 days by default.